Outcomes keep their beta status in Claude Managed Agents no matter which model runs the session. The feature, which pairs a described end result with a rubric and a grader, is in beta on every model. An agent on `claude-opus-5-6` and an agent on `claude-haiku-4-5-20251001` are both using a beta feature when they pursue an outcome, and both need the `managed-agents-2026-04-01` beta header.